# Timeline of a Zoom Video SDK Session Join on Windows

The partner-built Zoom plugin in the anthropics/knowledge-work-plugins repository includes a C++ example called Session Join Pattern. A run of that program proceeds in the following order.

**At startup, settings are loaded.** The program opens `config.json` and reads four keys. The key `jwt` supplies the JWT token for joining, while `session_name`, `password` and `user_name` supply the remaining details. What the example file shows, such as `"my-session"` and `"Bot"`, is sample placeholder data.

**Stage 1: Initialize.** The SDK object is created and initialized.

**Stage 2: Add the delegate.** The delegate, meaning the object that receives the SDK's event callbacks, is registered as a listener.

**Stage 3: Join.** The program joins the session with `audioOption.connect = false`, so audio is not connected as part of the join.

**Stage 4: Run the message loop.** The example calls this loop "NOT optional" and warns that callbacks will never fire in its absence. While `g_exit` is false, it removes each waiting Windows message, translates and dispatches it, and then sleeps before looking again:

```cpp
while (!g_exit) {
    MSG msg;
    while (PeekMessage(&msg, NULL, 0, 0, PM_REMOVE)) {
        TranslateMessage(&msg);
        DispatchMessage(&msg);
    }
    Sleep(10);
}
```

**Stage 5: Connect audio.** This last step takes place in `onSessionJoin`, the delegate's callback for a joined session. Since `onSessionJoin` is a callback, it depends on the loop from stage 4, which is why the loop comes ahead of the audio connection in the sequence.